**Claude for Word: account and usage limits**

Claude for Word, the Microsoft Word add-in generally available on Pro, Max, Team, and Enterprise plans, associates its use with the user's existing Claude account. That use is subject to the same usage limits as the account. Deployments through Amazon Bedrock, Google Cloud Vertex AI, Microsoft Foundry, or an LLM gateway are a different setup, since an admin can deploy those without individual Claude accounts.